When Claude hands back a GitLab project's open issues without asking anyone for credentials, GitLab access is set up correctly. No prompt is needed because Agent Proxy injects the stored personal access token on every API request to the GitLab host, at the network boundary outside the sandbox. To see this result, go to a channel where GitLab applies and request the open issues from one of your projects. That request verifies the Claude Tag GitLab connector.